A freelance developer has just finished the first draft of a prompt that has Claude write product descriptions for a pottery shop. The client asks what happens between now and launch.

After drafting a prompt for Claude, a developer typically has three options:

1. Test it once and decide that it is good enough. This carries a significant risk of breaking in production on unexpected inputs.
2. Test it a few times and tweak it for a corner case or two. This is better, but users will often still do things that the developer hasn't considered.
3. Run it through an evaluation pipeline, meaning automated testing that scores the prompt, then iterate on objective data.

The freelancer quotes the third option, explaining that it takes more work and cost upfront and gives much more confidence in the prompt's reliability.